**Poll mode in the MCP Events client SDK**

Poll mode is the request/response delivery mode of the MCP Events extension. Under the non-normative SDK guidance of SEP-3415 (created 2026-10-05), the client SDK runs one background loop per subscription. Each loop calls `events/poll` at the interval the server recommends, clamped to a configurable floor whose default is 1000 ms. Events go to the subscription's async iterator, and the caller neither implements nor manages the polling loop. In the illustrative Python client:

```python
sub = await client.subscribe("email.received", arguments={...}, delivery="poll")
async for event in sub:
    ...
```